A senior support agent at a payroll software company sent a sync bug to engineering on Monday. By Wednesday she has found a setting change that gets the customer working again, and she wonders whether the ticket still belongs in engineering's queue.

The customer-escalation skill in Anthropic's customer-support plugin, published in the GitHub repository anthropics/knowledge-work-plugins, states that "Not every escalation stays escalated." It gives four situations in which to de-escalate, meaning to step an issue back down after it was handed to another team:

- The root cause is found, and support can resolve it.
- A workaround is found that unblocks the customer.
- The issue resolves itself (the root cause should still be documented).
- New information changes the severity assessment.

Her case matches the second trigger: the customer is unblocked by a workaround, so under the skill's guidance she can de-escalate.